**Questions and Answers on Safety Reporting in the clinical-trial-protocol Template**

The answers draw on Sections 8.3.5 and 8.3.6 of the FDA clinical protocol template included in Anthropic's clinical-trial-protocol skill.

**Must every event follow the standard reporting process?**
Not necessarily. Section 8.3.5, Adverse Event Reporting, asks the writer to list, as applicable, disease-related events (DREs) that are common in the study population, such as expected events, and that will not be reported through the standard process. The protocol still has to describe how these events will be recorded and monitored.

**Does independent oversight affect notification?**
It can. When a Data and Safety Monitoring Board (DSMB), a safety monitoring committee, an independent safety monitor or a similar independent body oversees the study, expedited notification may be required. The template describes two possible scopes: all serious adverse events, or only the ones thought to be related to the study intervention.

**How quickly must FDA hear about a fatal or life-threatening reaction?**
For an unexpected fatal or life-threatening suspected adverse reaction, 21 CFR 312.32(c)(2) requires the sponsor to notify FDA "as soon as possible but in no case later than 7 calendar days after the sponsor's initial receipt of the information."

**Can an Investigational New Drug (IND) safety report describe a reaction in isolation?**
No. Under 21 CFR 312.32(c)(1), the sponsor must identify, in each IND safety report, all the IND safety reports previously submitted to FDA concerning a similar suspected adverse reaction. The sponsor must also analyze how significant the reaction is in light of previous, similar reports or any other relevant information.